**"Here is an example input with an ideal response"**

"Here is an example input with an ideal response" is a model introduction for an example in a Claude prompt. It applies the best practice of being explicit about what the prompt is showing. The sentence can precede the tagged input/output pair:

```xml
Here is an example input with an ideal response

<sample_input>
Great game tonight!
</sample_input>
<ideal_output>
Positive
</ideal_output>
```